**Looking for last week's log from a self-hosted Managed Agents server**

An engineer who needs an older log line, trace, or metric from self-hosted Claude Managed Agents won't find it saved by the server, because the server maintains no log files and no store of traces or metrics. Whether last week's data still exists depends on the systems that received it. The places to check are the log pipeline, the OpenTelemetry collector, and the tracing backend, since those three set how long the data lasts.